**`anthropic_beta_rbac_roles` (data source)**

`anthropic_beta_rbac_roles` is a data source in the Anthropic Terraform provider, meaning that it reads existing information into a Terraform configuration. What it reads are RBAC (role-based access control) Roles, which it returns in `items`, a read-only attribute list. The provider is in public beta, and Anthropic notes that breaking changes may require updates to a configuration. `terraform init` installs it from the Terraform Registry for any configuration that uses its only official source address:

```hcl
source = "anthropics/anthropic"
```